**I get that Claude agents can run in a cloud sandbox, but how do I set up the sandbox, start a run and watch it? Is that all one endpoint?**

It's split across two beta APIs in the Claude API. The Environments API configures sandbox templates for agent sessions:

```
POST /v1/environments
GET  /v1/environments
```

The Sessions API runs stateful agent sessions in managed cloud sandboxes, and it includes an endpoint for a session's event stream:

```
POST /v1/sessions
GET  /v1/sessions/{id}/events/stream
```

So the sandbox template is an Environments matter, while running and following the agent belongs to Sessions. Both APIs are in beta, and beta features are accessed with beta headers.